**Pocket glossary for Claude Managed Agents cloud environments**

These terms apply to Claude Managed Agents, which is in beta under the header `managed-agents-2026-04-01`. An environment is the sandbox configuration that an agent's sessions run on.

**`allowed_domains`.** A setting on the `web_search` tool. Under `limited` networking, a developer who wants `web_search` to search particular sites names them twice: in the environment's `allowed_hosts` and in the tool's `allowed_domains`.

**`allowed_hosts`.** The hosts that a `limited` environment permits. An entry added for the sake of the web tools is open to code in the sandbox as well.

**`always_allow`.** The default permission policy of the agent toolset. It lets `bash` commands run without approval. Combined with `unrestricted` networking, it means that nothing pauses a request that posts data, submits a form, calls an API or runs a script that alters data on an external site.

**Archive.** One of two ways to end an environment's persistence. After `client.beta.environments.archive(environment.id)` in the Python SDK, the environment is read-only and takes no new sessions.

**Delete.** The other way, done with `client.beta.environments.delete(environment.id)`. Until one of these two calls is made, the environment persists. `client.beta.environments.list()` shows the environments, and `client.beta.environments.retrieve(environment.id)` fetches a single one.

**Preinstalled runtimes.** Software that cloud sandboxes already include: common language runtimes, databases and command-line tools.

**Safety blocklist.** A general list of hosts that sandbox code cannot reach even with `unrestricted` networking. It is not an allowlist. It places no limit on which other sites the agent contacts or on what the agent does there.

**`unrestricted`.** The networking mode in which sandbox code can send requests to any internet host outside the safety blocklist.